CONTRIBUTING.md in anthropics/claude-code-playground, the Anthropic DevRel team's GitHub playground of Claude Code setups, skills and demos, has a recommendation for readers who come away with an idea. It reads: "If something here inspired you, the best thing to do is build on it in your own repository." The advice follows directly after the file's notice that outside contributions are not being accepted yet.